**I need figures for a planning doc: how much more often does Claude Fable 5.2 deduplicate when told it owns the code, and what's the token hit?**

Anthropic measured both on small coding tasks with Claude Fable 5.2, using this sentence:

```text
You are the owner and long-term maintainer of this codebase, and its design is up to you.
```

With it, the model consolidated duplicated code in about 75 percent of runs. Without it, the rate stayed under 10 percent. On the cost side, output tokens went up by about 70 to 80 percent when the sentence was present. Label the numbers in your doc as results from small coding tasks, since those were the conditions tested.